**Our laptops are all in MDM, but the server-side option for Claude Code settings looks easier. Is one actually stronger than the other?**

For devices enrolled in MDM (mobile device management) or another endpoint management solution, endpoint-managed settings provide the stronger security guarantees. These are Claude Code settings deployed to the device itself, and the settings file can be protected from user modification at the OS level.

Server-managed settings, which Claude Code fetches from Anthropic's servers on Claude for Teams and Claude for Enterprise plans, are the best fit for organizations without MDM or for users on unmanaged devices. With your fleet, endpoint-managed settings are the match. One exception matters: they don't reach cloud sessions in Anthropic-hosted environments, so configure server-managed settings too if your developers run those.